A hook named `register.tsx` is the only component that appears in the included-contents list of one GLP Labs plugin in the Claude marketplace. "Hook" is the type label that the listing places next to the file name. The plugin that ships this single listed hook is Gabbiere, a Verified entry in the "Claude history" category.